**Self-test: prompt wording and latency on the Claude API**

Each exercise concerns the `/claude-api latency-optimize` workflow. An *eval* is a project's test of answer quality.

**Exercise 1.** A team has chosen its model and effort level and will change neither. It has a runnable eval and wants a faster response through rewording. What tests the candidates?

*Answer.* `/claude-api hillclimb` with the goal "Cut latency" tries wordings against that eval.

**Exercise 2.** Same team, but no eval can be run. What changes?

*Answer.* The missing eval takes priority over the wording search. `/claude-api build-eval` builds one.

**Exercise 3.** True or false: well-chosen wording can reduce every part of the wait.

*Answer.* False. Wording shortens the wait in some places and has no reach in others. The latency guide covers it under the Output tokens lever, and the workflow explains both sides for the code at hand before offering `hillclimb`.

**Exercise 4.** A `/claude-api prompt-audit` reading produces this note: "Third paragraph of `system`; dated instruction; delete it." Is the note complete, and may it be reported as a speedup?

*Answer.* It is complete, since it gives the place, the pattern and the edit. It is still only a proposal. Calling it a win needs an eval showing that quality held and a measurement showing that the wait fell.

**Exercise 5.** How many rounds of questions about cost, quality, metric and percentile should the team expect?

*Answer.* One. The workflow makes a single multiple-choice `AskUserQuestion` tool call with four questions at most, worded as the guide fixes them, and the first option of each is marked "(Default)". With no eval, the quality question is skipped.